# Pairing tools on Claude Platform: the research agent

Anthropic provides a set of ready-made tools for the Claude API, and a request can list several of them in one `tools` array. They are designed to work together. A common design takes two tools that cover complementary stages of a workflow: the first gathers or discovers material, and the second processes it or acts on it. The standard pairings are starting points rather than prescriptions, and a developer can mix them to fit the task.

The research agent shows the principle clearly. It combines the web search tool, which finds sources, with the code execution tool, which analyzes and synthesizes what was found. Claude looks up the data and then writes Python to process it, arrange it in tables or visualize it.

```json
{
  "tools": [
    { "type": "web_search_20260209", "name": "web_search" },
    { "type": "code_execution_20260521", "name": "code_execution" }
  ]
}
```

This snippet is only the `tools` portion of a request, not the whole request body.

The pairing fits a question that has two demands at once: the information must be current, and the answer takes nontrivial computation over that information. "Compare this quarter's earnings across the top five cloud providers" is such a question. Search supplies the recent figures, and code turns them into a comparison.

A typical run has two steps and an optional third. Search comes first, and code runs on the results next. If that first pass exposes a gap, such as a missing figure for one provider, another search can follow to fill it.

The code execution tool runs server-side. An application that uses this pattern therefore has no client-side sandbox to manage for the Python that Claude writes.